**Getting structured results from an agent in TypeScript**

An application that needs agent results in a defined structure can describe that structure with a JSON Schema and hand it to the TypeScript Agent SDK's `query()` function. The schema is wrapped in an object with two fields: `type`, set to `'json_schema'`, and `schema`, set to the schema. That wrapper is assigned to the option `outputFormat`, which is `undefined` unless set. In the example, `reportSchema` is a JSON Schema object.

```typescript
import { query } from "@anthropic-ai/claude-agent-sdk";

for await (const message of query({
  prompt: "Hello",
  options: { outputFormat: { type: "json_schema", schema: reportSchema } },
})) {
  console.log(message);
}
```